Deepak is porting a company research agent from TypeScript to Python. He has a description of the fields the agent must return, and he needs to know where that description goes in each language, since the names don't look the same.

In the Claude Agent SDK, the feature is structured outputs, and setup has two steps. First, define a JSON Schema describing the shape of the data. Second, pass it to `query()`. The option is named `outputFormat` in TypeScript and `output_format` in Python.

In TypeScript, it sits inside `options`:

```typescript
options: { outputFormat: { type: "json_schema", schema: schema } }
```

In Python, it is an argument to `ClaudeAgentOptions`:

```python
options=ClaudeAgentOptions(
    output_format={"type": "json_schema", "schema": schema}
)
```

In both snippets `schema` is Deepak's JSON Schema, so the port mostly means changing the option's spelling and wrapping it in `ClaudeAgentOptions`.